**What counts as an ack in oncall-kit**

An ack, as defined by the `oncall-setup` skill in Anthropic's oncall-kit, is an explicit affirmative from a human after Claude posts a page-severity finding and @-mentions the routed owner: "ack", "on it", or the team's designated reaction from a person. Bot posts, alert traffic and passive emoji do not count. The skill suggests a 15-minute timeout before escalating, but the human sets both the clock and the ladder. Without those answers, the kit's Claude never re-pings on its own.